**How many readers fit this description?**

The membership coordinator of a cycling club wants to write to the most engaged readers of the club's beehiiv newsletter. He can say in ordinary words who he means, but he needs them gathered as a group, and he needs to know how large that group is.

On beehiiv, such a group of subscribers is a segment. The Beehiiv plugin, found in the Claude marketplace, includes `build-segment`, which turns a plain-language description of an audience into a beehiiv subscriber segment and reports how many readers it matches. It is intended for finding, grouping, targeting or counting subscribers.

Once the plugin is added to Claude, the coordinator describes the audience in a sentence of his own. From that description `build-segment` produces the segment and the count of matching readers.